# Two Messages to the Owner Compared: The CSV Handover and the Follow-Up

The worked example for social-content-engine, a skill in Anthropic's small-business plugin in the knowledge-work-plugins repository, includes two messages to Ray Okonkwo, owner of the made-up HVAC company Okonkwo Mechanical. One closes the first run, when Claude hands over a CSV of social posts. The other opens a run three weeks later.

| | CSV handover (Run 1) | Follow-up (Run 2) |
|---|---|---|
| What Claude points out | The Jul 8 Facebook row reuses the Instagram image, cropped to 1200×630 | The Kirby Street before-and-after, a "Proof" post, got the most comments |
| What waits on Ray | Importing the file and hitting schedule | Answering whether to extend the calendar |
| Dates involved | The July posting dates in the file | Jul 30, when the content gap begins |

The handover message looks at work already made. Claude flags the one row whose picture comes from another channel in a new crop, and it warns that "Nothing publishes until you import it and hit schedule."

The follow-up looks ahead. After noting that the before-and-after post led on comments, Claude asks whether Ray wants the calendar continued from Jul 30 with more proof posts at the same two a week.

The example attaches its closing judgment to the second message. Returning to the standing calendar, meaning the one kept on file between runs, reporting where it stands and offering to extend it is what the example says separates "a content operation" from "a campaign generator."